**Setting up conditions for success**

A prompt that states both the desired result and the way to reach it gets better work from Claude. Adding that detail may look like micromanaging the AI, but the aim is to arrange the conditions for a successful response. Claude Academy's course Claude with Google Cloud's Vertex AI teaches this idea under the name being specific.